The MyChatBot connector for Claude is the link between a Claude chat and a business's MyChatBot AI sales agent, the agent that talks to customers on a website, Telegram, WhatsApp and Instagram. Through the connector, the business both builds the agent and runs it by writing to Claude in plain English. Its marketplace listing says no dashboard needs to be opened for this.